On weekends, a developer chats with Claude about recipes and travel plans. During the week, her employer is an Anthropic customer, and she builds software on Claude. She has noticed that these are two different relationships with the same company and is curious whether Anthropic's explanations of personal data speak to only one of them.

They speak to both. Anthropic's Privacy Policy, Data Processing Addendum and Help Center articles together explain how Anthropic handles personal data in two situations. The first is when the data comes directly from consumers. The second is when Anthropic acts as a processor for its customers, which means handling the data on a customer's behalf.

To understand either side, she can turn to that same set of three resources, keeping in mind as she reads whether her question is about the consumer situation or the processor situation.